A 1-4 scale, kept consistent across competencies, is how candidates are rated in the interview plans that Claude produces with Anthropic's human-resources plugin. Every level on the scale comes with a clear description of what it looks like. This rating tool is the scorecard defined in the plugin's interview-prep skill.